**How does the clinic letter-drafting skill keep client letters readable, and where do its rules come from?**

The client-letter skill in the legal-clinic plugin of Anthropic's claude-for-legal repository runs a plain-language check. The standards come from the clinic's config file at `~/.claude/plugins/config/claude-for-legal/legal-clinic/CLAUDE.md`, which the skill loads first, along with the supervision style and clinic contact information. The check calls for short sentences and no jargon, and it enforces a reading level target. In the skill's workflow, the check comes after the letter type is matched to a template and before the draft is output with its AI-assisted label and supervision routing.